A Security posture attestation, a person's recorded statement on the claude.ai Security posture page of how the organization stands on a control, is stored by Anthropic. What is kept is the control's latest attestation together with any comment saved with it. This storage applies even when the organization uses customer-managed encryption keys, zero data retention for Claude Code, or a HIPAA-ready Enterprise plan.